The Janssen Project has supported both issuing and accepting ID-JAGs (Identity Assertion JWT Authorization Grants) for MCP Enterprise-Managed Authorization since version 2.2.0, and it is listed as Available for each role. The support is off by default and sits behind the `identity_assertion_authz_grant` feature flag. Janssen targets revision 04 of the IETF draft that defines ID-JAG. Implementations track different draft revisions, so that number is worth comparing with the revision other products in the flow target.